While answering a customer who asked for a copy of her data, a support lead noticed that the response included a type of information that earlier responses had never contained. He wonders whether anyone will connect this to the privacy policy.

The weekly sweep of the policy-monitor skill, in Anthropic's privacy-legal plugin from the claude-for-legal repository, reads saved DSAR (data subject access request) responses as one of its output types. From them it extracts any new data categories surfaced that weren't in previous DSAR responses, along with any systems added to the systems list. It then flags data categories that are collected but not stated in the privacy policy. If the new type of information is missing from the policy, the sweep flags it. It runs with:

```
/privacy-legal:policy-monitor
```